Seeing a new look live is the natural next step after a brand change in Anthropic's Small Business plugin. To get a branded page in front of the owner right away, Claude is told to summarize the change in a single line and suggest either `/monday-brief` (the Monday brief) or `business-pulse`, which answers "how's the business doing?" No more than three offers are allowed, and an offer declined earlier in the session isn't made again. These closing instructions come from the brand-style skill.